bubblewrap, the Linux sandboxing tool that Anthropic Sandbox Runtime (srt) uses to enforce filesystem rules with bind mounts, parses no more than 9000 arguments, which corresponds to about 3000 mounts. When an srt profile expands beyond that limit, wrapping the command fails with an error. The same wrap-time failure occurs when the command is too long by itself to fit in one argument.